Each term, a university's course platform has an agent clear out last semester's generated handouts. The developer keeps the permission in a `NOTES.txt` file in the workspace saying deletion is fine, yet never mentions deletion in the task itself, and wonders where the server looks for what she actually wants.

With the `auto` permission policy in Claude Managed Agents, the server evaluates each tool call and treats session content as material to assess, not as instructions to follow. Two places count as the developer's intent: text posted in `user.message` events and the description of a `user.define_outcome` event. A file the agent reads arrives as a tool result, which does not count.

Stating the deletion plainly in the `user.message` can lead the server to allow a call it would otherwise deny. Some calls are evaluated as high-risk regardless. End-user text relayed in either place also counts as her intent.